`caller`, found on the `tool_use` block of a Claude API response, tells you which caller invoked the tool: the model directly, or code running in the code execution sandbox. For sandbox calls the tag is always `code_execution_20260120`. The version of the code execution tool that the request declared makes no difference, so a request built on `code_execution_20260521` still gets `code_execution_20260120` in its response blocks. The field therefore identifies the kind of caller and can't be used to tell which code execution version was declared.